**SEP-2260's case for simpler transports**

SEP-2260 (2026-02-16) argues that tying Model Context Protocol (MCP) server requests to client requests simplifies transport implementations. Arbitrary server-initiated request/response flows require a persistent connection from server to client. Once `roots/list`, `sampling/createMessage` and `elicitation/create` must be associated with a client request, a transport only needs request-scoped bidirectional communication.